A ferry operator's inference team already reaches the Claude API from several SPIRE-identified workers. Now the marketing team, whose services live in another namespace, wants access, and someone proposes shortening the existing access pattern until it covers both groups.

Workload Identity Federation supports scoping by path segment. A federation rule whose `subject_prefix` is `spiffe://prod.example.com/ns/inference/*` matches every workload registered under that namespace, which is appropriate only if all of them should map to the same Anthropic service account. For the second namespace, create a separate rule and a separate service account instead of widening the first rule:

```json
{
  "name": "spire-marketing",
  "issuer_id": "fdis_...",
  "match": {
    "subject_prefix": "spiffe://prod.example.com/ns/marketing/*",
    "audience": "https://api.anthropic.com"
  },
  "target": {
    "type": "service_account",
    "service_account_id": "svac_..."
  },
  "workspace_id": "wrkspc_...",
  "oauth_scope": "workspace:developer",
  "token_lifetime_seconds": 600
}
```

The marketing workloads put the new rule's `fdrl_...` ID in `ANTHROPIC_FEDERATION_RULE_ID`.